The address mcp.makebox.ai is where the connector bundled with one Etsy plugin in the Claude marketplace connects. That plugin, which produces a listing's title, 13 tags, description and category and saves them as a draft, is Create Listing for Etsy, and its connector is named Makebox.